**I assumed every Office app has its own extra telemetry. What do Word, PowerPoint and Outlook add?**

Of those three, only Word does. In Office agents traces sent to a custom OpenTelemetry collector (Claude Enterprise or direct-provider deployments), the Word surface, labeled `doc` in `agent.surface`, has document-edit funnel events that track the lifecycle of an edit:

- `office_agent.doc_edit_received_total`
- `office_agent.doc_edit_parsed_total`
- `office_agent.doc_edit_applied_total`
- `office_agent.doc_proposed_edit_reviewed_total`

Word spans have no `sheet.cells_*` attributes, which belong to Excel. PowerPoint (`slide`) and Outlook (`mail`) add no surface-specific attributes or events at all, so queries for those two apps rely on the common schema that all Office agents surfaces share.